SP 800-207 Zero Trust Architecture is a document that NIST published in 2020. The National Security Agency (NSA) followed it in 2026 with its Zero Trust Implementation Guides, abbreviated ZIGs. Anthropic's guide on Zero Trust for AI agents cites both as the concrete guidance produced by the industry's shift away from perimeter-based security, and says that together these frameworks codify a set of principles that redefine how organizations approach security.